Covered Models carry restrictions that qualify an otherwise simple data-retention status for one Claude Platform feature. That feature lets Messages API requests on supported models skip Claude's up-front reasoning by setting `thinking.type` to `"disabled"` or `"between_tools"`. It is called turning off thinking, and subject to the restrictions on Covered Models, it is eligible for zero data retention (ZDR).